**Q: Finance asked me whether a long chain of backup models in Claude's client-side refusal fallback could cost us full price. Could it?**

A: Yes, depending on which models you list. The client-side refusal fallback middleware (beta) in the Claude SDKs retries a refused request on the entries of your fallback list. That list has no length limit, and an entry may name any model. Billing is where the choice matters: only some models count as permitted fallback models, and a model outside that set answers at its normal price with no fallback credit. Check every entry against the permitted fallback models if you're counting on the credit, because the middleware lets you list the others too.